A useful test of Claude API code controls the reply and inspects what was sent. Anthropic's Rust SDK (beta) supports both halves with a mock: `push_message()` queues a response, `client()` returns a client to call, and `last_request()` exposes the recorded request. The type is `MockHttpClient` in `anthropic::transport::mock`, and it becomes available through the Cargo feature `test-util`.

```bash
cargo add anthropic --features test-util
```

```rust
let api = MockHttpClient::new();
api.push_message(Message::mock("Hi!"));
let message = api.client().messages().create(params).await?;
assert_eq!(message.text(), "Hi!");
```